The rust-analyzer-lsp plugin, which provides Claude Code with a Rust language server, ends its README's list of installation methods with a manual download. Under that option, pre-built rust-analyzer binaries are downloaded from the releases page of the rust-lang/rust-analyzer GitHub repository, at https://github.com/rust-lang/rust-analyzer/releases. The plugin itself is in Anthropic's anthropics/claude-plugins-official repository, and its README recommends rustup over this route.